**One request too early: $0.92 instead of $0.75**

A Claude Sonnet 5 triage-agent session cost $0.75 USD when an effort switch and an added tool arrived on the first request after compaction, and $0.92 USD when they arrived one step sooner. The summarization step accounted for the gap: $0.21 USD rather than $0.04 USD, because 81,000 tokens of context were written to the 5-minute prompt cache instead of being read from it. Anthropic measured the costlier arm on August 25, 2026, across six sessions that placed both changes on the compaction-triggering request.